An administrator who wants an inventory of the organization's API keys, or who needs to modify an existing key, can do both through the Claude Admin API. Listing and updating are served at the REST path `/v1/organizations/api_keys`. A shell script would call `ant beta:organization:api-keys` with `list` or `update`, while a Python program uses the `list` and `update` methods on `client.beta.organization.api_keys`.